**Q: I've used plenty of REST clients, so I expected a PATCH or PUT for editing a telemetry destination. What does the Anthropic Python SDK actually send, and where are create and fetch?**

Updates are sent as POST. An organization's telemetry destinations are managed through the beta resource `client.beta.organization.telemetry_destinations`, and three of its methods each return a `BetaTelemetryDestination`:

- `create(**params)` sends POST /v1/organizations/telemetry_destinations.
- `retrieve(destination_id)` sends GET /v1/organizations/telemetry_destinations/{destination_id}.
- `update(destination_id, **params)` sends POST /v1/organizations/telemetry_destinations/{destination_id}.

```python
# client is your Anthropic Python SDK client; params holds keyword arguments
destination = client.beta.organization.telemetry_destinations.update(
    destination_id, **params
)
```

What separates create from update on the wire is the path: only the update URL carries the `destination_id`. `retrieve` takes that ID and nothing else.